`ant auth login` is the sign-in command of the `ant` CLI for the Claude API. It opens an OAuth flow in the browser against the Claude Console and saves the credentials that result on the local machine. Later `ant` commands use those stored credentials when they call the API.

```bash
ant auth login
```